**Decision guide: does the MCP Apps plugin match your project?**

The Claude marketplace lists a plugin named MCP Apps. Four questions, each answered from what its listing states, show whether it fits a given piece of work.

*What are you trying to build?* The plugin shares its name with the thing it helps produce. Its stated purpose is building MCP Apps that have interactive UIs (user interfaces), so a project to make an app of that kind falls within what it is described as covering.

*Which tool are you working in?* According to the listing's summary line, MCP Apps is a Claude Code skill. A developer who does their building in Claude Code is using the product that the description names.

*Which kit will the app be created with?* What the plugin provides is a set of skills for creating MCP Apps using the MCP Apps SDK, a software development kit. If the plan is to create the app with that SDK, the plugin's skills address the same task.

*Does verification status matter to you?* On the Claude marketplace, the MCP Apps plugin is marked "Anthropic verified." Its page has also displayed 2,088 installs.

A developer who works in Claude Code, wants an MCP App with an interactive UI, and intends to create it with the MCP Apps SDK matches each part of the plugin's description.